# Case Study: Ms. Okafor's Informational Text

Ms. Okafor is a 7th grade science teacher featured in "Creating high quality AI outputs", a 10-minute video in Claude Academy's "AI Fluency for K-12 Educators" course. Her students span a wide range of readers, and she uses AI to draft a differentiated informational text for them. The draft is only her starting point, because she goes on to apply her knowledge of the content to evaluate and revise what AI produced.

Her work illustrates the Description-Discernment loop, the course's model of fluent AI use. In this tight cycle a person describes what they want, the model responds, the person discerns which parts are useful, and the person describes again with more precision. Description is the asking half of the cycle, and Discernment is the judging half.

The video credits three things with moving a generic AI draft to something suited to an actual classroom:

- **Specific context**, supplied when the teacher describes the request.
- **Iterative feedback**, given across repeated passes through the loop.
- **Pedagogical judgment**, exercised when the teacher assesses each response.

A teacher following the same process keeps the judging half in place. The course states that Discernment isn't optional and that outputs should be evaluated when accuracy matters. A science text that students will learn from is such a case. The course names two practical moves for it: flagging claims to verify, and asking for citations.